**Q: `client.getMediaStream()` gives me undefined in the Zoom Video SDK for Web. Why?**

Check where the call sits relative to the join. In the Zoom Video SDK for Web, `client.getMediaStream()` must be called only after `client.join()` completes, and calling it earlier returns undefined. The `video-sdk/web` skill in the Zoom plugin for Claude flags this ordering as critical and calls it the number one issue that causes video or audio to fail. Await the join, then ask the client for the stream:

```javascript
await client.join(topic, signature, userName, password);
const stream = client.getMediaStream();
```

Once you hold the stream, you can call `await stream.startVideo()` and `await stream.startAudio()`.